A Go service writes shipping-delay notices with Claude Sonnet 5.5. The notices are short, so the developer capped output just above their usual length. Some replies now stop mid-sentence, even though the visible text is well under the cap and no reasoning appears in the response.

The cap is `max_tokens` on the Claude Messages API, and it covers more than the reply. On Claude Sonnet 5.5, thinking (the reasoning the model does before answering) counts toward that limit even when the thinking content is not returned. A limit sized for the notice alone can therefore run short.

The developer should raise the value so that it has room for both the thinking and the reply. Field spelling depends on the SDK language. Go and C# use `MaxTokens`, while Java and PHP use `maxTokens`. The model's maximum is 128,000 tokens.